A founder selling a majority stake in his software business asks his banker which numbers and deal terms will appear on the anonymous page that goes to buyers.

The teaser skill in Anthropic's Investment Banking plugin (GitHub repository anthropics/financial-services) covers both at the bottom of its one-page teaser. The financial summary is a table or set of key metrics, and its template has five rows with placeholders: Revenue ($XXM), Revenue Growth (XX% CAGR, the compound annual growth rate), EBITDA ($XXM), EBITDA Margin (XX%) and Employees (XXX). The transaction overview follows in 2-3 sentences. It states what is being offered, which may be a 100% sale, a majority stake or growth equity. It also gives the indicative timeline and the contact information for expressions of interest. In the founder's case, the overview would say that a majority stake is on offer.